A postdoc in an immunology lab has just received sequencing results for thousands of individual cells. Before she clusters anything, she wants to know which cells are too poor in quality to keep. The single-cell-rna-qc skill covers this job. It belongs to the Bio-Research plugin in Anthropic's GitHub repository anthropics/knowledge-work-plugins, and it runs automated quality control (QC) on single-cell RNA-seq data following scverse best practices. It uses MAD-based filtering, a way of detecting outlier cells, and produces comprehensive visualizations. The skill is meant for requests to run QC, filter low-quality cells, assess data quality, get QC metrics or plots, detect outliers with MAD, or follow scverse/scanpy best practices. The postdoc's request to filter low-quality cells is one of those listed cases. The plugin can be used with Cowork or installed directly in Claude Code.